A yoga studio owner wants simple buttons in her browser class app: one to turn her camera on or off, and one to silence her microphone during quiet stretches. Her developer needs to know which calls sit behind each button.

In the Zoom Video SDK for Web, local camera and microphone are controlled through the media stream object, `stream`, obtained with `client.getMediaStream()` after joining. The partner-built Zoom plugin's web reference lists the methods, and each is awaited:

```javascript
// Camera
await stream.startVideo();
await stream.stopVideo();

// Microphone
await stream.startAudio();
await stream.muteAudio();
await stream.unmuteAudio();
```

The camera button calls `startVideo()` or `stopVideo()`. Audio begins with `startAudio()`, and the quiet-time button then switches between `muteAudio()` and `unmuteAudio()`.